**Q: I just started with Claude Code and I'm staring at an empty prompt. Is there a list of things I can type?**

Yes, the Claude Code prompt library. It is a collection of prompts that you copy and paste into Claude Code, tagged by task and role. Use it when you're unsure where to start, or to explore ways of working that you haven't tried yet.

Treat the entries as starting points rather than scripts. They contain sample details such as file names and numbers, and you should replace those with your own before sending. For example:

```
write tests for app/parsers/feed.py, run them, and fix any failures
```

Here you would swap `app/parsers/feed.py` for the file in your project that needs tests.